**Where do server settings go on each platform?**

*Question:* An upgrade note for self-hosted Claude Managed Agents tells me to change a server setting. Which file, and at what level? We run Kubernetes in one place and Docker Compose in another.

**Answer:** On Kubernetes, put server settings under the `server.config` key in the server values file, `cma-server-values.yaml`. On Docker Compose, they go in `compose.config.yaml`.

Chart values are a separate category. When an upgrade item is marked Kubernetes, it names a value of the Helm chart, and such values sit outside `server.config`. During an upgrade, edit the copies of these files that belong to the new release, unless the item tells you otherwise.